**Q: Could someone give me the bare skeleton for consuming server-sent events from a Claude Managed Agents session with the Anthropic PHP SDK? Open, read, clean up.**

There are three steps. Open the session's server-sent event (SSE) stream with `streamStream()` on `$client->beta->sessions->events`, passing the session ID and a streaming transporter in `requestOptions`. Read it with an ordinary `foreach`. Call `$stream->close()` once the loop has finished.

```php
$streamingClient = new GuzzleHttp\Client(['stream' => true]);

$stream = $client->beta->sessions->events->streamStream(
    $session->id,
    requestOptions: ['transporter' => $streamingClient],
);

// send your user.message here, after the stream is open

foreach ($stream as $event) {
    // handle $event->type; break when the session is done
}
$stream->close();
```

The transporter is required in practice, since PHP's default buffered client never returns on this open-ended stream.